Getting a particular look for a presentation made by Claude is easier with an example than with adjectives. A written description of the style is less effective than letting Claude see slides that already have it. A user who owns an earlier deck with the right appearance should therefore share that file with Claude as a style reference when requesting the new deck.